Keiko maintains an open-source library and worries that a password or access key could end up written into one of its files. She wants content checked first. The advanced reference of the hook-development skill in plugin-dev (anthropics/claude-plugins-official) offers a secret detection hook, a script that inspects a Claude Code tool call's input:

```bash
#!/bin/bash
input=$(cat)
content=$(echo "$input" | jq -r '.tool_input.content')

# Check for common secret patterns
if echo "$content" | grep -qE "(api[_-]?key|password|secret|token).{0,20}['\"]?[A-Za-z0-9]{20,}"; then
  echo '{"decision": "deny", "reason": "Potential secret detected in content"}' >&2
  exit 2
fi

exit 0
```

The script extracts `.tool_input.content` and tests it with `grep -qE`. The pattern looks for a keyword such as `api_key`, `password`, `secret` or `token`, followed closely by a run of 20 or more alphanumeric characters. A match sends the deny decision to stderr with the reason "Potential secret detected in content" and exits 2. Without a match, the hook exits 0.